The "Shared with you" tab in Claude's Projects section lists the projects that other people have shared with a user on a Team or Enterprise plan. Alongside that listing, the user receives an email notification when someone shares a project with them. The email tells them about the newly shared project and the permission level they were given.